Leila runs engineering at a twelve-person agency. Her developers all use Claude Code, but each prompts it differently, many open with long blocks of pasted rules, and the results drift from the agency's house style. Nobody on the team has built reusable instructions before, so she needs training that starts from zero and ends at something the whole team can adopt.

The Claude Academy course "Introduction to agent skills" covers that range. It begins with writing a first SKILL.md, the file that holds a skill, which is guidance that Claude Code reads automatically when a request matches. It finishes with a full skills-based workflow that keeps Claude consistent, context-efficient, and aligned with a team's standards. Leila can have her developers take the 6 lessons, about 1 hour in total, and then turn the house style into skills.